**How many tests of each kind**

Few end-to-end (E2E) tests, some integration tests and many unit tests: that is the proportion Anthropic's Engineering plugin sets out for a test suite. The E2E tests are described as slow and high in confidence, the integration tests as medium in speed, and the unit tests as fast and focused. Stacked with E2E on top, integration in the middle and unit tests at the base, the three levels make up the testing pyramid used by the plugin's testing-strategy skill.